**Troubleshooting: a covered model is unavailable through a cloud provider**

**Symptom.** A team reaches Claude through Amazon Bedrock, Google Cloud's Agent Platform, or Claude in Azure Foundry and cannot use a covered model (a Mythos-class model or another model Anthropic designates as covered).

**First check.** Find out whether the organization runs with zero data retention (ZDR). Covered models require prompts and outputs to be retained for 30 days under a policy effective June 9, 2026. That change applies only to ZDR workspaces in Claude Console, Claude Code with ZDR in Claude Enterprise, and ZDR access through AWS Bedrock, Google Cloud Agent Platform, or Microsoft Foundry. An organization outside those groups has no retention setting to change.

**Fix on Amazon Bedrock.** Enable retention, following AWS Bedrock's documentation. The retained data stays in AWS.

**Fix on Google Cloud's Agent Platform.** Enable retention, following Google Cloud's Agent Platform documentation. The retained data stays in GCP.

**Fix on Claude in Azure Foundry.** Retention is configured for each Azure Subscription. If Zero Data Retention is configured, create a separate Azure Subscription and use it to access covered models.

**When the blocked tool is Claude Code or Cowork.** On Amazon Bedrock or Google Cloud's Agent Platform, Claude Code uses the organization's cloud credentials and therefore follows the retention setting of that cloud environment. The remedy is to enable retention in the cloud environment, after which retained data stays in the provider's environment. Cowork accessed through either of those two platforms follows the same rule.